**Does the self-hosted Agent Proxy stop sessions from reading cloud secrets with its identity out of the box?**

These blocks are off by default. The `SELF_HOSTED_AGENT_PROXY_BLOCK_DANGEROUS_CLOUD_CALLS` environment variable is empty until you set it, and empty blocks none of these calls. Once set, it adds blocks on sessions' calls that can expose secrets, cloud credentials, or the proxy's machine.

The variable applies to calls that use a secrets file entry with `identity: aws_credentials` or `identity: gcp_access_token`, and in part to a `gcp_id_token` entry. The blocks are best effort, so treat the identity's AWS permissions or Google Cloud roles as the real limit. Whether or not you set the variable, keep hosts such as secret stores and identity services out of an `aws_credentials` or `gcp_access_token` entry's `allowed_hosts`.